A hobbyist named Wen built an MCP server for birdwatching logs and owns a domain. While writing notes for the release steps, Wen wonders whether the kind of key has to be spelled out on every login or whether the tool assumes one.

The `mcp-publisher` CLI does assume one. For domain-based authentication to the official MCP Registry (currently in preview), both `mcp-publisher login dns` and `mcp-publisher login http` accept an `--algorithm` flag, and its default value is `ed25519`.

Wen's proof record, the published line that holds the public key, looks like this:

```text
v=MCPv1; k=ed25519; p=CmELkdW27Q+pySZRD1ezkXAG/SbeDhGWAjtuKKMKixg=
```

Since `k=` says `ed25519`, the default already agrees with it and Wen can leave the flag out. The default is only right under that condition: the flag must match `k=`, so a record declaring `ecdsap384` would fail verification with the default in place.